**Is the `page` parameter on the compliance roles list a page number?**

*I assumed page=2 would give me the second batch of roles. Then I noticed the token looks like base64, so should I decode it and build my own?*

Do neither. For List Compliance Roles in the Claude Compliance API (`GET /v1/compliance/organizations/{org_uuid}/roles`), the optional `page` query parameter takes a pagination token copied from the `next_page` field of an earlier response. Sending it returns the following page of results. Treat the token as an opaque string: don't parse it or interpret what it contains, because its format may change without notice.

```bash
curl -G "https://api.anthropic.com/v1/compliance/organizations/$ORG_UUID/roles" \
    --data-urlencode "page=$NEXT_PAGE" \
    -H 'anthropic-version: 2026-10-21' \
    -H "Authorization: Bearer $ANTHROPIC_COMPLIANCE_API_KEY"
```

Here `$NEXT_PAGE` holds the previous `next_page` value, unchanged.